**New Claude Tag connectors in existing threads**

A Claude Tag connector gives Claude, working in Slack, access to one of an organization's systems. When an admin adds a connector while a thread is already running, it works in that thread, because connectors are enforced on each request. Claude does not announce the addition there, however. To put the new connector to use in the existing thread, ask Claude to use the service by name.